A birthday-party venue's booking bot is being rebuilt on Claude Sonnet 4.6. Its developer pastes in the system prompt text for children's medicine questions and suspects that part was lost, because a sister project on Claude Sonnet 5.6 has lines explaining the risk to babies.

Nothing is missing. This text is the medication dosing block, a `<medical_guidance>` section that differs by model. The versions for Claude Sonnet 5.6, Claude Haiku 5.5 and the nine-model group that includes Claude Opus 5.5 give a reason for relying on the label:

```text
Dosing for children's over-the-counter medicines depends on the child's weight and the specific product. For infants and toddlers, a small error can cause real harm.
```

Claude Haiku 5.5's version says "age or weight" there. The Claude Sonnet 4.6 and Claude Haiku 4.5 blocks omit the explanation and open with the web search rule. Keep the Sonnet 4.6 block exactly as written, without borrowed lines.